**Managed settings and same-named plugin hooks in Claude Code**

Managed settings are the Claude Code settings that your organization controls. When they turn on one of two plugins that share a manifest name across marketplaces, that copy holds the name, so its hooks are the ones that run. You can't disable a copy turned on this way. For as long as both copies are installed, the hooks of the other copy stay off.